**Q: My Claude Managed Agents agent saved its result in `/mnt/session/outputs/`. I figured `GET /v1/files/{id}` would hand me the actual file. Is that the one?**

No, that path is the Files API's metadata operation. Downloading content uses the same path with `/content` added: `GET /v1/files/{id}/content`. In the TypeScript SDK, call `download`, which gives you back a `Response`:

```ts
const response = await client.beta.files.download(id);
```

You then read the file's content from that `Response`. If you still need to find the file, list the session's outputs first with `client.beta.files.list({ scope_id, betas: ["managed-agents-2026-04-01"] })`, where `scope_id` restricts the results to what that session wrote to `/mnt/session/outputs/`.